`ask()` appears first in a minimal form in Anthropic's Python inventory agent tutorial for the Claude API. It stores the question as a user message and makes one call to `send()`, the helper that requests a response from `claude-opus-5-6`. The illustrated output stops at the `tool_use` for MUG-7, and no answer follows.

```python
def ask(question: str) -> None:
    print(f"> {question}")
    messages.append({"role": "user", "content": question})
    send()
```

The next version places `send()` inside a `while True` loop, which lets Claude receive tool results and complete its answer.